**Custom command files in Claude Code and the Claude Agent SDK**

Custom command files are flat Markdown files stored in `.claude/commands/`. Each filename becomes the name of a command, which you run by sending `/<name>` in a prompt. In Claude Code and the Claude Agent SDK they behave the same way as skills, but they are the older of the two artifact forms. Skills, each a directory with a `SKILL.md` file, are the recommended successor.